**Which fonts go with Desert Rose in the theme-factory skill? Do I need one typeface for titles and a different one for paragraphs?**

One font family covers both. The Desert Rose theme in the theme-factory skill of Anthropic's anthropics/skills repository specifies FreeSans Bold for headers and FreeSans for body text. Its typography entry in `desert-rose.md` reads:

```
- **Headers**: FreeSans Bold
- **Body Text**: FreeSans
```

A presentation styled with Desert Rose therefore sets its headings in FreeSans Bold and its running text in plain FreeSans.